# Troubleshooting async tools on the Claude Messages API

Async tools let an application answer a slow call with a `tool_result` whose `status` is `"running"` and send the output afterwards as a late result. Claude pauses by calling `wait`, the tool declared as `wait_20261101`. The feature needs no beta header of its own.

**A shared helper adds `is_error: false` to every result.** A block may carry `status` or `is_error`, never both, and the `false` value doesn't exempt it. Drop `is_error` wherever `status` is set.

**A failure is sent with empty content.** `status: "failed"` requires non-empty text, exactly as `is_error: true` does:

```json
{
  "type": "tool_result",
  "tool_use_id": "toolu_01",
  "status": "failed",
  "content": "Job job-17 crashed before any test ran."
}
```

**The same conversation is moved to batch processing.** Batch processing doesn't allow a `status` field on `tool_result` blocks. That covers `completed` and `failed` as well as `running`, so calls there can't be async.

**The `wait` call is answered with `status: "running"`.** A wait call takes only an ordinary `tool_result`, placed in the next `user` message. Late results that are ready go in that message beside it. To delay, leave the wait call unanswered for a while, which is called holding it.

**Claude treats a job as finished too early.** Look at the first running result. Content that sounds like a final outcome can cause this reading. Shorten it to a statement that the work is still running plus a job ID, move the output to late results, and keep text from outside sources out of it.

**The prompt cache is gone after a long wait.** A hold that lasts longer than the cache's lifetime loses the cache. Compare the time you held the call with that lifetime.